# Design Note: Where Claude Stops to Ask While Building a Design System

A design system in Claude is a page of brand decisions, such as colors, type and components, that Claude builds from. The feature is in beta on Pro, Max, Ultra, Team and Enterprise plans. Each way of filling in the page has points where Claude puts a question to the person.

**Before running a build.** With Sync from GitHub, components are the person's choice. Claude presents the ones it found and asks which to include. It can only bring them in by running the project's build, and it asks ahead of that step.

**Before removing a token.** A later GitHub sync updates changed values and adds new ones, while usage notes, overview text, fonts and assets are kept. A token, meaning a named design value, that has vanished from the code is handled differently: Claude lists it and asks before taking it out.

**Before building from a connected tool.** With Build from connectors, meant for a brand kept in a design tool, shared drive or wiki, Claude checks which connector has brand or design work, says which it found and offers to build from it. When nothing is connected, Claude asks a few short questions about the brand and writes a draft from the answers.

**Before going beyond uploaded files.** With Upload brand files, the first draft is small on purpose, and Claude asks whether to stop there or continue. If the files don't show a value, Claude is designed to ask before filling it in.